**Q: Early in a long Claude Code session I told Claude to always use pnpm. After I ran `/compact`, it went back to npm. What happened, and how do I stop it?**

An instruction that vanishes after compaction has one of two origins. Either it existed only in the conversation, or it lives in a file that loads on demand, such as a subdirectory CLAUDE.md or a rule with `paths:` frontmatter, and that file hasn't loaded again yet.

Yours sounds like the first case, since you typed it in chat. Put it in CLAUDE.md to make it persist: the project-root file is re-read from disk after `/compact`. You can tell Claude "add this to CLAUDE.md" or edit the file yourself through `/memory`.